**I work in accounting. What do ABC Legal's finance agents handle, and is there anything on the marketing side?**

Two finance agents appear in Anthropic's August 2026 customer story on ABC Legal's use of Claude Managed Agents. An AR-remittance agent parses a remittance email, builds the NetSuite payment-application file, posts it to Slack for one-click approval, and then imports it. A second agent runs daily and renders a capitalize-or-expense verdict on each engineering ticket. On the marketing side, the team runs a Google Ads analyst agent that posts a weekly recommendation for the channel lead.